# Troubleshooting: input tokens stay high after Claude searches the web

**Symptom.** An application that uses the web search tool on the Claude API shows more input tokens than the user's messages explain, and the count remains high in turns after the search.

**Cause.** Search results count as input tokens. This applies while Claude keeps searching within a single turn, and it applies again in later turns of the conversation. The search fee of $10 USD per 1,000 searches is a separate charge and does not cover these tokens.

**How to check.** Read the `usage` object of the response. Token counts appear at the top level, and server-side tool activity appears under `server_tool_use`:

```json
{
  "usage": {
    "input_tokens": 105,
    "output_tokens": 6039,
    "cache_read_input_tokens": 7123,
    "cache_creation_input_tokens": 7345,
    "server_tool_use": {
      "web_search_requests": 1
    }
  }
}
```

Here `web_search_requests` is 1, so the response reports a single search. At $10 per 1,000, that search adds one cent. The token fields beside it are priced at the rates of the model in use.

**Explanations to rule out.**

* *The search returned many results, so it was billed several times.* Each search counts as one use regardless of how many results come back. The results are paid for as tokens.
* *Failed searches inflated the search fee.* A web search that ends in an error is not billed.

**Related field.** If the application also uses the web fetch tool, its activity is reported in the same place as `web_fetch_requests`.